**Production planning: how mature is EFS on Bedrock, and where do we sign up?**

*Two things I need for our roadmap. What stage is Enterprise Frontier Safeguards at on Amazon Bedrock, and whose door do we knock on to get it?*

It's a beta, and the door is AWS's. Enterprise Frontier Safeguards (EFS) on Amazon Bedrock is both obtained and configured through AWS, so the Claude Console plays no part in getting access or in setting it up. When you plan the work, account for the beta status: some controls and data retention on Bedrock can differ from what Anthropic's EFS guide describes, and AWS is the party to ask for details. Include a task for connecting your own Amazon S3 bucket too, since EFS is only live once that is done.